**MIP labels: coverage of chat files and project files**

MIP labels (Microsoft Purview sensitivity labels) reached the Compliance API on December 9, 2026, as a beta for Claude Enterprise organizations. Coverage depends on where you look. The Activity Feed shows labels for files that members upload to either a chat or a project. The file metadata endpoint and the chat messages endpoint can return labels for files in chats.